**Exercises with answers: Claude Files API calls in Python**

Try each task before reading its answer. All of them assume `client = anthropic.Anthropic()`, Python SDK 0.124.0 or later and no beta header. The Files API, which stores files under IDs, can't be used on Amazon Bedrock or Google Vertex AI.

**Exercise 1.** Upload `photo.png` and print the value that a message would use to refer to it.

*Answer.* Images take the same three-part tuple as PDFs: filename, content, content type. The value to print is `id`.

```python
image_file = client.files.upload(
    file=("photo.png", open("photo.png", "rb"), "image/png"),
)
print(image_file.id)
```

**Exercise 2.** Given only that ID, print the stored file's name and MIME type.

*Answer.* Fetch the metadata for the single file.

```python
file_info = client.files.retrieve_metadata(image_file.id)
print(file_info.filename, file_info.mime_type)
```

**Exercise 3.** A skill has created a text file with the ID `file_011CNha8iCJcU1wXNR6q4V8w`. Print its contents without writing to disk. What changes if you want bytes, or a saved copy?

*Answer.* Download it and call `text()`.

```python
file_content = client.files.download("file_011CNha8iCJcU1wXNR6q4V8w")
print(file_content.text())
```

For bytes, call `file_content.read()` instead. For a saved copy, use `file_content.write_to_file("output.txt")`. Writing `file_content.text` without parentheses is a mistake, since `text` and `read` are methods.

**Exercise 4.** Can the code from Exercise 3 retrieve the photo from Exercise 1?

*Answer.* It cannot. You uploaded the photo yourself, and downloads are limited to files made by the code execution tool or skills.